The Competitive Landscape part of the initiating-coverage skill's report template, in the equity-research plugin of Anthropic's anthropics/financial-services repository, has three elements. The first is a competitive positioning matrix, a 2x2 chart of the company against competitors on key dimensions. The second is a table comparing the company with four competitors (Comp A through Comp D) on revenue, growth %, market share, gross margin and key differentiator. The third is a narrative of 2-3 paragraphs on competitive strengths and weaknesses, market positioning, share gains or losses, and competitive moats.